A support engineer named Aaliyah builds a dashboard button that sends a ticket's text into the Claude app. Her first version pastes the raw text, with its spaces and slashes, straight into the link. She also notices that very long tickets arrive with their endings missing.

Two rules for Claude Desktop's `claude://` deep links apply to her button. First, every parameter value must be URL-encoded, meaning special characters are replaced by percent codes: a space becomes `%20` and a slash becomes `%2F`. That holds for file paths as much as for prompts:

```
claude://code/new?q=Fix%20the%20failing%20test&folder=%2FUsers%2Fme%2Frepo
```

Second, prompt text passed in the `q` parameter is truncated to roughly 14,000 characters, which explains the clipped tickets. Aaliyah changes her button to encode each value before assembling the URL, and to trim the ticket to its relevant part so the prompt stays under that approximate limit.